When a request goes to `claude-mythos-preview`, it can carry a JSON schema for the response to follow. So can requests to `claude-mythos-5`, `claude-mythos-5-1` and `claude-mythos-5-2`. In the Fable line, the models with this ability are `claude-fable-5`, `claude-fable-5-1` and `claude-fable-5-2`. What these Claude models support is called structured outputs, the feature to use when an answer needs the format of an API response.